# A pairing session on token providers in the Anthropic SDK

Two engineers were wiring an ECS task to the Claude API with Workload Identity Federation (WIF), which exchanges an AWS STS identity token for an Anthropic access token. This Python code was on the screen:

```python
import os

import anthropic
import boto3
from anthropic import WorkloadIdentityCredentials


def get_sts_web_identity_token() -> str:
    sts = boto3.client("sts", region_name="us-east-1")
    resp = sts.get_web_identity_token(
        Audience=["https://api.anthropic.com"],
        SigningAlgorithm="RS256",
        DurationSeconds=300,
    )
    return resp["WebIdentityToken"]


client = anthropic.Anthropic(
    credentials=WorkloadIdentityCredentials(
        identity_token_provider=get_sts_web_identity_token,
        federation_rule_id=os.environ["ANTHROPIC_FEDERATION_RULE_ID"],
        organization_id=os.environ["ANTHROPIC_ORGANIZATION_ID"],
        service_account_id=os.environ["ANTHROPIC_SERVICE_ACCOUNT_ID"],
        workspace_id=os.environ.get("ANTHROPIC_WORKSPACE_ID"),
    ),
)
```

**Ines:** There are no parentheses after `get_sts_web_identity_token` in the credentials. Is that a typo?

**Tomas:** No. `identity_token_provider` receives the function, not its result. That lets the SDK call STS again each time it refreshes.

**Ines:** And the function only has to return a string?

**Tomas:** A `str` holding the token, which boto3 puts in the response's `WebIdentityToken` field. Watch the brackets on `Audience`. It is a list even though we pass one value.

**Ines:** Where does `WorkloadIdentityCredentials` come from?

**Tomas:** It is imported from `anthropic` and goes to the client as `credentials`. Besides the provider, it takes the federation rule, organization, service account and workspace IDs.

**Ines:** The billing team writes C# and the web team writes PHP. Do they use the same option name?

**Tomas:** Each SDK has its own. C# has `IdentityTokenProvider` and PHP has `identityProvider`. In TypeScript it is `identityTokenProvider`, in Go `option.WithFederationTokenProvider()`, in Java `IdentityTokenConfig`, and in Rust `.identity_token()`. The repeat call to STS on refresh happens where the option takes a token provider.